The claude-code-playground procedure for adding an entry has four steps, which Anthropic staff carry out in the private source repository:

1. Copy `_template/README.md` into a new folder under the right directory, as shown by the directory map in the root README.
2. Work through every item in `_template/PREFLIGHT.md`.
3. Run the private repository's pre-flight scan locally.
4. Open a pull request using the pull request template.

The steps are listed in the CONTRIBUTING.md of anthropics/claude-code-playground.